# Parallel tool use in the Claude API

Tool use lets an application describe functions to Claude and run them when Claude asks. Claude's request to run a function arrives as a `tool_use` content block, and the application's answer goes back as a `tool_result` block. Parallel tool use means that one assistant turn can hold several such requests. It is the default behavior of the Claude API on supported models such as `claude-opus-5-6`: Claude may call more than one tool in a single response. That response has a `stop_reason` of `tool_use`, and its content can list several `tool_use` blocks.

The word "parallel" describes how Claude issues the calls. How they get executed belongs to the developer, because the API sets no execution order. An application can start every call at once with `asyncio.gather` or `Promise.all`, work through the calls one by one in the order they appear, or mix the two approaches.

The nature of the tools should drive that choice. Lookups that only read data and don't depend on each other are usually safe to run concurrently, which lowers latency. Sequential execution might be the better fit when tools have side effects, touch shared state, or need a particular order.

The reply has the same shape under any strategy. Each `tool_use` block receives exactly one `tool_result`, the `tool_use_id` field on the result identifies the call it answers, and all of the results travel together in the next user message. If Claude asks for four lookups in one turn, the application sends one user message that contains four `tool_result` blocks.